Two lookups come back empty in a Ruby app for a yoga studio. The developer searched Claude's response for a block of type `"text"`, then later tried `contact[:name]` on the parsed result.

The app uses structured outputs, the Claude API feature that makes a response follow a JSON schema, and it sent that schema as a plain hash. In the Claude Ruby SDK the block type is the symbol `:text`, and the block's text holds the JSON. Parsing it with `JSON.parse` produces a hash keyed by strings:

```ruby
text = response.content.find { it.type == :text }.text
contact = JSON.parse(text)
p contact
```

`response` is what `client.messages.create` returned. For a contact-extraction schema, the printed hash looks like `{"name" => "John Smith", "email" => "john@example.com", "plan_interest" => "Enterprise", "demo_requested" => true}`. So the comparison uses a symbol, while the values are read as `contact["name"]` and `contact["demo_requested"]`.